An online coding bootcamp grades homework with an agent that declares a custom tool named `run_tests`, taking a `test_path` string. The developer now has to hand the SDK the function behind that name, along with a description of its input.

For the Claude Managed Agents session tool runner, which executes allowed custom tool calls, tools are written with the `betaZodTool` helper in the Anthropic TypeScript SDK. The input shape is a Zod schema, with `z` imported from `zod/v4`:

```typescript
import { betaZodTool } from "@anthropic-ai/sdk/helpers/beta/zod";
import { z } from "zod/v4";

const runTests = betaZodTool({
  name: "run_tests",
  description: "Run the test suite",
  inputSchema: z.object({ test_path: z.string() }),
  run: async () => "All 42 tests passed.",
});
```

The `name` must match the custom tool's name on the agent, so `run_tests` stays exactly as declared there. The finished object goes into the `tools` array of the beta call `client.beta.sessions.events.toolRunner`. An older runner can run a denied call, so the bootcamp uses the latest SDK.